Re-issuing a turn suits a dropped connection or unparseable tool JSON, but it is the wrong response when the output never conformed to the schema. In that case a streaming loop over Claude's beta tool runner in TypeScript should halt, and `@anthropic-ai/sdk` releases before 0.121.0 would run that turn's tools if it did not. After `finalMessage()`, the condition shows up as the `stop_reason` value `schema_enforcement_failed`, tested with a cast.

```typescript
const message = await messageStream.finalMessage();
const schemaFailed = (message.stop_reason as string) === "schema_enforcement_failed";
```